**I ran the compaction demo from the Claude Cookbook context engineering notebook, and the agent never called memory. Is something broken?**

No, that is how the example (published March 20, 2026) is built. The memory tool spec is defined up front, but it joins the research agent's tool list only when you pass a `memory_handler` to `run_research_session`. The baseline, clearing and compaction runs do not get the memory tool, so the model has nothing to call. The Python agent loop makes the decision here:

```python
tools = list(BASE_TOOLS)
if memory_handler is not None:
    tools.append(MEMORY_TOOL_SPEC)
```

`MEMORY_TOOL_SPEC` is `{"type": "memory_20250818", "name": "memory"}`, the Claude API memory tool, and `BASE_TOOLS` holds the agent's three custom tools. The `memory_handler` argument defaults to `None`, so supply one for any run that should have memory.